**The `md5` field of Get artifact metadata**

`md5` is a string field returned by the Claude API compliance endpoint `GET /v1/compliance/apps/artifacts/{artifact_version_id}`. Its value is the MD5 hash of the artifact content, written in lowercase hexadecimal and computed on the UTF-8 encoded text. The hash matches the `content` field that the sibling `/content` endpoint returns, so it describes the same text that a client would download there.